A hobbyist plans a tool that tidies a photo archive and wants to start from Anthropic's orchestration mode example for the Claude API, in which parallel subagents run shell commands. He assumes those commands are fenced off from the rest of his laptop and is about to launch it from an administrator account.

That assumption is wrong. The example uses the Anthropic-defined `bash_20250124` tool and executes it locally with no sandbox. Every command runs with the permissions of the process that launched the example. The Python function responsible says so in its docstring:

```python
def run_bash(command: str) -> tuple[str, bool]:
    """Run a shell command and return (output, is_error). No sandbox: example code only."""
```

The handler's 60-second timeout and 8000-character truncation limit duration and output size, and they leave access untouched. Launched as administrator, the commands carry administrator permissions, so the account that starts the process determines their reach.